**How many thinking blocks do I remove after a Claude API binding error?**

*The 400 says the block is bound to a different conversation and points at one position. I don't want to use a beta header. Deleting that single block should be enough, right?*

Delete more than that. The position in the error is only the first failing block. Strip that block and every `thinking` and `redacted_thinking` block that follows it, both within the same message and in all later messages. Then retry the request. The removal has to stick, so leave the stripped blocks out of subsequent requests in the conversation too. This approach is the alternative to setting `thinking.block_binding.prefix_mismatch_behavior` to `"drop_block"`, which needs the `thinking-binding-controls-2026-08-01` beta header.